**Ramp limits versus rate limits on the Claude API**

Ramp limits on the Claude API cap how fast an organization's token usage on a model can grow, and Anthropic states that they are separate from the organization's rate limits. Staying under rate limits therefore does not rule out a rejected request. After a sharp jump in traffic, a request can return a 429 `rate_limit_error` even though the organization has not reached its rate limits.